A conditional write to a Claude Managed Agents memory store (public beta) is rejected when the content hash it sends differs from the memory's current one, as happens after a concurrent writer changes the text. The developer then fetches the memory again and retries from what it now holds. For a Python SDK `client.beta.memory_stores.memories.update` call with a `content_sha256` precondition, this mismatch appears as a `409` named `memory_precondition_failed_error`.